Chat takes one more startup step than video or scheduled callback in the Contact Center iOS examples of the partner-built Zoom plugin. For those two channels, the `status == .initial` block holds a single call that initializes the service with its `ZoomCCItem`, named `item`:

```swift
if video.status == .initial {
    video.initialize(with: item)
}
```

The chat block holds two calls:

```swift
if chat.status == .initial {
    chat.initialize(with: item)
    chat.login()
}
```

That second call, made right after initialization and only for chat, is `login()`.